When a request to its research agent is declined, a patent-search firm's retry script simply resends it unchanged. The firm runs self-hosted Claude Managed Agents and wants a different model to take such requests instead.

Resending rarely helps, because the same request to the same model usually returns another refusal. On self-hosted Claude Managed Agents, model fallback fits this need: your own server can request a fallback model for you. A fallback model is another model that takes over a refused request. The "Model fallback" guide describes how the server makes that request.

Not every decline qualifies. A `general_harms` or `reasoning_extraction` refusal calls for removing the declined turn, rephrasing it, or clearing the history. The firm should still watch `session.status_idle` events and treat a turn as refused when `stop_reason.type` or `stop_details.type` is `refusal`.